**Q: I'm building a SaaS product on Claude and I'd rather not eat the API costs or resell tokens. Can my customers just pay for their own usage?**

Yes, Linked billing on the Claude API (currently in beta) is built for this. Each customer covers the Claude usage that happens inside your product through a Claude organization of their own. A customer does this by linking that organization to your product.

There is one piece of groundwork. No customer can link until you have registered your product as an OAuth app in the Claude Console. That setup is done a single time, not repeated for each customer who signs up. The app is what customers see and approve when they link.